**The root-cause-capa skill: purpose and governing rules**

Claude for Manufacturing, a plugin in the anthropics/claude-plugins-official GitHub repository, includes a skill named root-cause-capa. It brings sensor history, inspection measurements, maintenance records and prior tickets onto a single verified timeline. It then runs pattern checks in code, proposes ranked candidate causal chains, and drafts the 8D, a corrective action report with sections D1 through D8. CAPA stands for corrective and preventive action.

The skill covers the step between "we found a bad part" and "we fixed the reason." It describes that step as slow, expert work, and it attributes the slowness to where the evidence lives: in four systems that nobody looks at together.

Two rules govern the skill, and it calls them its "whole character."

The first rule is "Compute, do not eyeball." Control limits, run rules and group comparisons are calculated in code, and the skill's job is to interpret the computed result. The stated reason is credibility. A claim that a process "was drifting," made after looking at a data file, is the first thing a quality manager will test, and the skill calls it the fastest way to lose the room.

The second rule is "Rank, do not conclude." The output is a set of candidate causal chains, each with supporting and contradicting evidence, and never a single unqualified verdict. In the skill's view, a confident wrong root cause is worse than a ranked list, because it closes the investigation and the fix fails.